A compliance reviewer at a Claude Enterprise organization may find a chat in the Compliance API list that has no name and whose messages hold no content. Such a chat was deleted by its user in claude.ai. Its message content went with it, as did the attached files, the files generated by tools and the artifacts, with documented exceptions for content that remains after a delete. The record stays listed, and besides the empty `name` it is marked by a value in `deleted_at`.